Lena added a guard on what the API returns, hoping for a clearer error message, and her pull request to anthropics/anthropic-sdk-csharp was flagged.

REVIEW.md in that repository reports as Important a new runtime check of an API response, including a model's tool input, or a new runtime type check of input the caller's types cover, where the code could go on without it. A clearer error for a value that would fail anyway is not a reason, and neither is idiom or robustness.

Four cases are exempt:

- a null check on an optional value
- a value that decides a security or permission question
- a tool runner parsing a model's tool input into the tool's declared type
- reading into an error body that may not be an object, where the read would otherwise throw, though the fields it reads still pass through as-is